The /kb-article skill in Anthropic's customer-support plugin opens its list of knowledge base (KB) writing best practices with two points about the reader. The first is to write for the customer who is frustrated and searching for an answer, which means being clear, direct and helpful. The second is that every article should be findable through search using the words a customer would type.